# Troubleshooting: every new event fails in axt-verify at once

**Context.** The Access Transparency transparency log (beta) is a signed, append-only record of your organization's Access Transparency events, read through the Compliance API. `axt-verify`, Anthropic's open-source verifier, rebuilds a log entry, called a leaf, from each served event and checks an inclusion proof against the root hash in a signed checkpoint.

**Symptom.** A scheduled `run` ends with exit status `1`, and all new events report a proof that does not reproduce the signed root hash.

**First suspect: an outdated release.** A leaf's first byte is its version, which identifies the set of fields the leaf commits to. One log can mix versions. You need not track them, because the verifier rebuilds the applicable entries and accepts a match with one. A release that cannot rebuild a version, however, fails every event whose leaf uses it.

**Steps if you are behind the newest release:**

1. Copy the state file, and retain that copy with the output.
2. Install the newest release.
3. Run it against the original `--state` file.

The failures clear once the release rebuilds that version. If you were already current, or the failures survive the upgrade, you have a security finding.

**Other status `1` causes, all security findings:**

- An event in the run's window differs from an earlier run's record: other leaf bytes, another index, or a lost index.
- An event remains pending, meaning beyond the latest checkpoint, 24 hours after first being seen.
- One activity `id` appears at two indices, or twice at one index with differing content, in one run or one `events FILE` input.
- A leaf cannot be rebuilt, for example because a documented field is not a string, a field name repeats, or `type` is absent or an unrecognized Access Transparency variant.